**I'm new to this. People don't always convert right away, so how does the Automations.app attribution plugin for Claude handle the delay?**

That delay is called conversion lag, and the Attribution PPC & Organic - Automations.app plugin covers it with the read-only skill `attribution-conversion-lag`. The skill is for use when conversion lag and cohort maturity is the primary task. Its Claude marketplace listing describes two steps. The skill chooses a consistent date basis, either the acquisition date or the conversion date. It also estimates maturation, meaning how a cohort's conversions fill in over time, and it bases that estimate only on comparable historical cohorts that are available.